**Where does the elicitation request actually go? I can't find where the server puts its question or where my client puts the answer.**

In the Model Context Protocol (MCP) specification version 2026-07-28, elicitation is how a server asks the user for more information through the client. The server's question, an `elicitation/create` input request, travels inside `InputRequiredResult.inputRequests`. The `InputRequiredResult` is what the server sends back while processing your client's original request. Once the user has responded, your client retries that original request and places the elicitation result inside `inputResponses` on the retry.

These two locations hold for form mode, where the user fills in structured data through the client. URL mode, where the user is sent to an external page, uses exactly the same pair: `inputRequests` for the question and `inputResponses` for the answer.